`SDKERR_SUCCESS` is the example that the Zoom plugin's Meeting SDK troubleshooting guide uses to warn against misreading error codes:

```
SDKERR_SUCCESS = 0
```

The guide notes that in the Zoom Meeting SDK an error code of 0 often means success. It says "often" and not "always", and for that reason it tells developers to check the SDK's enum values, the named constants behind each numeric code, to learn what a given code means.